Spending less on an agent that operates a computer can begin with smaller images. Internal testing points to 1080p as a good balance of performance and cost, and workloads under tighter cost pressure can go lower while keeping strong performance. For Claude Opus 4.8 computer use, those cheaper options are 720p or 1366×768. Confirm the choice through testing on your own use case, and consider trying different effort settings, since these can help adjust the model's behavior too.